**Is there a Claude plugin for the automatic emails an app sends, like receipts and login links?**

Yes. The Claude marketplace on claude.com lists a plugin named "Transactional Email & Deliverability - Automations.app". Transactional emails are the messages tied to something a user or customer did, such as an order receipt or a password reset. The plugin provides 8 skills for building this kind of email, and its listing names three types of website that it is meant for: ecommerce, SaaS (software as a service), and service websites. The listing describes work that runs from drafting the messages to mapping events to templates, diagnosing delivery problems, and planning a move between email providers.